Medicaid pharmacy and utilization datasets are left out of the bulk `SOURCES` list in the anthropics/healthcare fraud-detection skill and are pulled on demand for each detector that needs them. Finding one still means resolving it by dataset title, as with the DCAT catalog of data.cms.gov, although the JSON that comes back is shaped differently. The difference arises because the catalog at `https://data.medicaid.gov/api/1/…` is DKAN, the format that data.medicaid.gov uses.